**How do I let a colleague try my Linked billing app before launch?**

*Where in the Claude Console do I give someone access?*

Add them as a test user, a person allowed to link an organization to a Linked billing app (Claude Platform OAuth, beta) that isn't live yet:

1. Go to the OAuth apps page in the Console and open the app.
2. Switch to the **Settings** tab and look under **Who can link** for the **Test users** list.
3. Type the email address of your colleague's Claude account and click **Add**. Do the same for anyone else you want to include.
4. Finish by clicking **Save changes**.

Adding follows two clicks: **Add** for each address, then **Save changes** for the list. You need the Admin role in your organization to do this.